**Q: We use Claude Code with Claude Platform on AWS. A teammate refreshes credentials from the `/login` menu, but I don't see that option. What am I missing?**

Check two things: your version and your configuration. Claude Code 2.1.186 (June 22, 2026) added an option named "Claude Platform on AWS - refresh credentials" to `/login`. It is offered when `awsAuthRefresh` is configured, so having a recent version isn't enough by itself.

Run `claude --version` first to confirm that you are on 2.1.186 or later. Then compare your configuration with your teammate's and see whether `awsAuthRefresh` is set on your side. With both conditions met, type `/login` and pick the refresh option from the menu.